**Seeing which tools a search found**

To learn which tools Claude 4.5 or a later model discovered with the Claude API's built-in tool search, look for the block whose `tool_use_id` equals the search call's `srvtoolu_...` ID. Inside its `content` is a JSON object like this:

```json
{
  "type": "tool_search_tool_search_result",
  "tool_references": [{ "type": "tool_reference", "tool_name": "get_weather" }]
}
```

Each `tool_name` identifies one match. The enclosing block has the type `tool_search_tool_result`, and it must remain unmodified in the conversation history that is passed back on the next request.